**How to lay out the `Review` sheet in a tabular-review workbook**

The tabular-review skill in the corporate-legal plugin of Anthropic's anthropics/claude-for-legal repository follows an Excel Output Spec when it writes its workbook. These steps cover `Review`, the main grid.

1. **Set the rows.** Row 1 is a merged cell holding the work-product header, taken from the `## Outputs` section of the plugin config. Row 2 holds the column labels. From row 3 down, each document gets one row.
2. **Set the columns.** Column A holds the document name or path. Columns B onward follow the schema, one per schema column and in schema order.
3. **Attach the evidence.** After every data column, add a hidden `_source` column containing `[quote] | [location]`. Put the same quote and location in a cell comment on the data cell, so that hovering reveals them even though `_source` is hidden.
4. **Add the reviewer's column.** Each pair of data column and `_source` column is followed by a `Verified` column. Leave it blank for the reviewer to fill, and give it dropdown validation with `✓`, `✗` and `?`.
5. **Fill cells by state.** An `answered` cell has no fill. Cells that are `unclear` or `needs_review` use `#FFF2CC` (light yellow), and `not_present` cells use `#EFEFEF` (light gray).

The spec also lists prohibitions that affect this layout. Cells in the data region must not be merged, because lawyers will sort and filter. A long quote must not be truncated to fit; wrap the text or place the full quote in the comment. The grid must never be written without the `_schema` and `_summary` sheets, since the spec regards that self-documentation as what makes the file trustworthy.